An agent in Claude Managed Agents (beta) sometimes gets back a tool result saying that its custom tool call was denied. On the application side, the matching behavior is to run nothing for that call. Since the application executes custom tools itself, it has to check before running, or it can run a call that was refused. The signal to skip is an `evaluated_permission` of `deny` on the call.